**Decision guide: where to look something up about Zoom Rivet**

A developer working with `@zoom/rivet`, Zoom's Rivet JavaScript package, can start from the Rivet Reference Map. This is a reference file of the rivet-sdk skill in the partner-built Zoom plugin, which lives in the anthropics/knowledge-work-plugins repository on GitHub. It covers documentation, modules, API shapes and sample repositories, and it sorts its outside links into two groups: canonical documentation and links for validation.

**When the need is documentation,** the map names three canonical places:

- For the product docs, go to developers.zoom.us/docs/rivet/.
- For the JavaScript docs, go to developers.zoom.us/docs/rivet/javascript/.
- For the TypeDoc reference, go to zoom.github.io/rivet-javascript/modules.html.

**When the question is which modules exist,** the TypeDoc module index is the origin of the map's answer. By the map's account, that index has entries for Accounts, Chatbot, Meetings, Phone, Team Chat, Users and Video SDK, seven modules in total.

**When the need is to validate Rivet work,** the map points to four GitHub repositories, all under the `zoom` account:

- The Rivet sample app is `zoom/rivet-javascript-sample`.
- The ISV starter sample is `zoom/isv-rivet-starter`.
- The Rivet server sample is `zoom/Rivet-Server-Sample`.
- The source of the Rivet package itself is `zoom/rivet-javascript`.

Two of those names are easy to confuse. The one that ends in `-sample` after `rivet-javascript` is the sample app, while `zoom/rivet-javascript` with no suffix holds the package source.